The Zoom Chatbot API gets its own entry in the scopes reference of the team-chat skill, part of the partner-built Zoom plugin for Claude in the anthropics/knowledge-work-plugins GitHub repository. According to that reference, the Chatbot feature uses bot credentials. Typical setup includes two things: enabling the feature and using the bot token. The reference names no individual scopes for the Chatbot API, unlike its entry for the Team Chat API, where it lists `chat_message:write` and `chat_channel:read` as common scopes.